**Questions and answers on Claude Design, from Nate Parrott's July 24, 2026 article**

*What kind of work does Parrott most want people to make?*
Parrott, a product designer at Anthropic, encourages designers to think about how to make their creations alive, whether in Claude Design or any other tool. The Claude Design pieces he likes best do not fit into existing boxes. He lists docs with interactive simulations, slide decks that talk to you, diagrams that double as videos, and designs that serve as their own editors.

*Where does that idea come from?*
He credits a talk by Bret Victor called "Stop Drawing Dead Fish", which he says every designer should watch at some point. The line he quotes from its blurb is "Everything we draw should be alive by default."

*Must I wait for each result before asking for more?*
No. Claude Design lets you queue multiple messages at once, and you can keep talking while Claude is still busy with the previous turn. New changes or tasks do not depend on a finished result.

*Where does Claude Design run?*
According to the article, it works inside any conversation with Claude, and that includes Claude Code and the Artifacts tab.

*Which plans include it?*
As of the article's date it was in beta on paid plans: Claude Pro, Max, Ultra, Team, and Enterprise.

*I already use claude.ai/design. Do I need to move?*
Parrott writes that nothing changes for people who already work there.